Reviewing a pull request for a Claude Code plugin, Omar notices a server address that starts with `http://` and a command that is granted every tool the server offers. He wants to know whether to ask for changes.

Both go against the security practices in the `mcp-integration` skill of the plugin-dev plugin (anthropics/claude-plugins-official). URLs for MCP (Model Context Protocol) servers should always use secure connections, meaning HTTPS or WSS, so `"url": "https://mcp.example.com/sse"` is right and the `http://` form is not. The skill also says to scope permissions by pre-allowing only the necessary tools, each by full name:

```markdown
allowed-tools: [
  "mcp__plugin_api_server__read_data",
  "mcp__plugin_api_server__create_item"
]
```

It marks the wildcard form, `allowed-tools: ["mcp__plugin_api_server__*"]`, as the one to avoid. Omar can request both fixes.